**Postmortem: a Claude API workspace default that restricted nothing**

*What happened.* A team on the Claude API wanted all of its Messages API traffic, which used claude-opus-5-6, to run in the US. It set the workspace's `default_inference_geo` to `"us"` and left `"global"` among the allowed geos. An inference geo is the geography in which model inference runs for a request. A week later an engineer noticed that one service still sent `inference_geo: "global"` on its `POST /v1/messages` calls, and that those calls were being accepted.

*Why.* A request gets its inference geo in one of two ways: it carries `inference_geo` itself, or it omits the parameter and falls back to `default_inference_geo`. The default covers only the second case, and any request may override it with another allowed geo. The setting that limits a workspace is `allowed_inference_geos`.

*Fix.* The team sent an Update Workspace request through the Admin API with `allowed_inference_geos` narrowed to `"us"`, placed inside the `data_residency` object. It left `default_inference_geo` out, since a field omitted from an update keeps its value. The kept value, `"us"`, met the rule that the default must be one of the allowed geos.

*Effect.* The service's `"global"` requests began to fail with a 400 error, which the API returns when the requested geo is missing from the allowed list. A 400 also comes back when `inference_geo` is sent to a model earlier than Claude 4.6, but that cause did not apply to claude-opus-5-6.

*Follow-up.* Each service now logs the `inference_geo` field of the response's `usage` object, which reports where inference ran:

```json
{
  "usage": {
    "input_tokens": 25,
    "output_tokens": 150,
    "inference_geo": "us"
  }
}
```